The Spend Limits API and the Plugins API belong to the administrative endpoints reserved for Claude Enterprise (claude.ai) organizations. Groups, custom-role reads and Claude Academy enrollments are Enterprise-only in the same way. Three more Enterprise-only interfaces are in beta: the Claude Tag API, the project tag endpoints and the Claude Code Managed Settings API. A Claude Console organization can call none of these.